A developer who wants structured training on using Claude through Google Cloud's Vertex AI can take a single course that runs from API access to agents. It begins with Accessing Claude with the API, moves through Prompt evaluation, Prompt engineering techniques and Tool use with Claude, then continues with Retrieval Augmented Generation, Features of Claude, Model Context Protocol, and Agents and workflows. A Final assessment closes it. Claude Academy lists this course under the title "Claude with Google Cloud's Vertex AI".